A self-hosted Managed Agents environment is subject to two restrictions on Claude Platform on AWS, the Anthropic-operated service with AWS authentication and billing. The first concerns sessions: one that runs on a self-hosted environment and tries to attach a memory store is rejected at session create. The second concerns workers: an environment key generated in the Console does not work against the AWS endpoint. Workers authenticate instead with IAM/SigV4 or an AWS-Console API key, together with the `AnthropicSelfHostedEnvironmentAccess` managed policy.